**I screen whole sectors at once and don't have time to open every company profile. Do the predictions in Crunchbase MCP say how sure they are, and how many are there?**

According to Crunchbase, every prediction in Crunchbase MCP, its Claude marketplace listing for private market data, carries a confidence tier. Crunchbase says this tier lets you rank an entire market by likelihood instead of reading profiles one at a time, which matches the screening you describe. The predictions are forecasts of what a company is likely to do next, such as funding, acquisition or IPO. On volume and freshness, Crunchbase states that the feature is "Powered by 15M+ predictions refreshed weekly."